# Worked example: claiming a lease with curl on the Claude API

This example sends heartbeats by hand to show how a lease on a work item in a Managed Agents self-hosted sandbox environment is maintained. In normal use, the pre-built environment worker in the SDKs and CLI makes these calls automatically. The beta endpoint is Record Heartbeat, and its URL contains two strings, the `environment_id` and the `work_id`.

**The basic request.** The POST has no body, so it declares `Content-Length: 0`, and it carries the Managed Agents beta header:

```bash
curl https://api.anthropic.com/v1/environments/$ENVIRONMENT_ID/work/$WORK_ID/heartbeat \
    -X POST \
    -H 'Content-Length: 0' \
    -H 'anthropic-version: 2026-10-21' \
    -H 'anthropic-beta: managed-agents-2026-04-01' \
    -H "Authorization: Bearer $ANTHROPIC_API_KEY"
```

**The first heartbeat.** To claim an unclaimed lease, set the query parameter `expected_last_heartbeat` to the literal `NO_HEARTBEAT`. The optional `desired_ttl_seconds` query parameter asks for a TTL (time to live) as a number of seconds; 120 below is only an illustration.

```bash
curl "https://api.anthropic.com/v1/environments/$ENVIRONMENT_ID/work/$WORK_ID/heartbeat?expected_last_heartbeat=NO_HEARTBEAT&desired_ttl_seconds=120" \
    -X POST \
    -H 'Content-Length: 0' \
    -H 'anthropic-version: 2026-10-21' \
    -H 'anthropic-beta: managed-agents-2026-04-01' \
    -H "Authorization: Bearer $ANTHROPIC_API_KEY"
```

**Reading the answer.** Look at `lease_extended` first. This boolean reports whether the heartbeat succeeded in extending the lease. Then read `ttl_seconds`, which gives the effective TTL that was applied to the lease. The request expresses what the caller desires, and `ttl_seconds` is the figure that actually applies.

**Later heartbeats.** Save the `last_heartbeat` string from the response. On the next call, replace `NO_HEARTBEAT` with that string, echoed exactly, and repeat the same step with each new response. A value that does not match the stored one produces 412 Precondition Failed, except when the work item is `stopping` or `stopped`, where the server makes no comparison.